Priya, a program manager at a publishing house, has a kickoff meeting next week for the company's Claude deployment. Dozens of choices are still in motion, and she wants to know which ones would hurt most to get wrong.

A Claude Enterprise rollout has four hard-to-undo settings: domain claiming, how many organizations to run, the group mapping, and retention. Because these are difficult to reverse, they get a specific check before the stakeholder kickoff. Each one should be in one of two states: already decided, or on an owner's desk with a decide-by date.

Priya goes down the four. The organization count and the group mapping are settled. Domain claiming and retention aren't, so she confirms who owns each and records the date by which that person will decide.